**Q: Built the Claude sign-up flow for my connector. No "Continue with Claude" popup anywhere. Why?**

Check two things. The **Continue with Claude** dialog box, part of the Sign in with Claude beta, is off for your connector's listing until you ask Anthropic to turn it on. Building the flow doesn't enable it.

Even after it's on, some people never see it. Examples are members of Claude Enterprise organizations and people using the Claude mobile apps. If you tested as an Enterprise member or from a mobile app, the missing dialog box is expected. Factor those groups in when you estimate how many people your connector's sign-up path reaches.